**If I send just one field inside `match` when updating a federation rule, does it merge with what is stored? And can I point the rule at another issuer?**

It does not merge. Although the Claude API's beta Update Federation Rule endpoint (`POST /v1/organizations/federation_rules/{federation_rule_id}`) is a partial update, `match` and `target` are each replaced as whole objects when you set them. Include every matcher field you want to keep in the new `match`, and remember that all populated matcher fields must pass. The `target` object is replaced the same way, and it is currently always a `service_account` target.

The issuer cannot be changed: `issuer_id` is immutable, so an update can't move an existing rule to a different issuer.